**`is_error: true`: which computer use failures it covers**

`is_error: true` on a `tool_result` covers three kinds of trouble in the computer use toolset (`computer_toolset_20260801`) on Claude Platform: a screenshot capture that fails, coordinates that fall outside the display bounds, and an action that fails to run. The block's structure stays the same across all three, and only the message differs, stating what went wrong. For an out-of-bounds `scroll`, with wording chosen by your application:

```json
{
  "type": "tool_result",
  "tool_use_id": "toolu_01Yc5h8UmZ2xNv4qA7bP9fRd",
  "toolset_name": "computer",
  "content": "Error: Scroll coordinate is outside the display bounds.",
  "is_error": true
}
```